Claude Code runs the build, test, lint and local-run commands it is given, so they need to be written down correctly. It also benefits from knowing the team's naming, error-handling and file-layout conventions, its "we use X, not Y" choices, and a roughly three-sentence account of the main components and how they talk to each other. Add firm limits like "all API routes need auth middleware" or "do not edit `generated/`," plus the pitfalls that catch newcomers. All of this belongs in `CLAUDE.md`, the markdown file loaded at session start.